An internal auditor opens an old defect write-up that gives no count of bad parts and lists a stock location nobody has walked yet. He wants to know whether later analysis will quietly fill those holes with numbers. Under the claude-for-manufacturing plugin's contract for the nonconformance report (NCR), found in anthropics/claude-plugins-official, the `root-cause-capa` skill does not supply missing quantities.

When `qty_found` is null, the skill uses `qty_found_reason` and never fills in a count. That field says what the original record holds instead, for example "NCR-2026-0141 records no count; its only figure is one measurement in free text". A containment entry with `checked: false` is carried forward as unverified and never treated as zero. The contract calls a location that nobody has walked yet the most dangerous kind of containment entry, one that must not read as clear.